An automotive supplier's developer has made a key in AWS KMS and registered it with Anthropic. He wants to try it on the workspace behind an internal design-notes assistant for a week, then remove it if it gets in the way.

A trial like that isn't possible. On Claude Platform on AWS, attaching a customer-managed key (your own encryption key) to a workspace that uses Enterprise Frontier Safeguards (EFS, in beta) is permanent. It also turns off some features, so he should read the limitations of customer-managed keys and what changes with a key before he saves.

If he goes ahead, he opens the workspace's Data retention page in the Claude Console and selects the key under **Encryption key**. A key can be selected only after it has been created and registered. EFS doesn't require one, and a workspace without a customer-managed key uses an Anthropic-managed key.